A customer support lead with no engineering help wants to test whether Claude can draft refund replies like his own. He assumes that testing needs special tooling, but a simple eval (an evaluation of how well Claude performs on a specific type of task) requires no complex infrastructure. It has four steps:

1. **Gather examples.** He collects 5-10 replies he has already written.
2. **Create test prompts.** He writes prompts that would generate similar replies, including the context he would naturally have when doing the work.
3. **Compare outputs.** He runs the prompts and sets Claude's responses beside his own. Does Claude capture the key information? Are tone and style appropriate? What is missing or could be improved?
4. **Refine.** He adjusts the prompts, adds examples to show Claude what good looks like, or identifies where human review is essential.